**Listing Claude API user profiles worked until I added `enforcement_status[]=banned`. Now it's a 400. Is my filter syntax wrong?**

The syntax is fine, so check the request's `anthropic-beta` header. If it has `user-profiles-2026-09-04` or an earlier user profiles beta, the `enforcement_status[]` list filter returns a `400`:

```
anthropic-beta: user-profiles-2026-09-04
```

That header value has a second, quieter effect. Responses omit `enforcement_status` (the summary of a profile's open restrictions and bans) and `enforcement_actions` (the list of those open actions). In such a response, the absence of the fields says nothing about whether the profile is banned.

Remove that user profiles beta from your requests. This clears the cause of the `400` and brings both fields back.